Section 2.3.1 Known Potential Risks of the FDA clinical protocol template, an asset of the clinical-trial-protocol skill in Anthropic's anthropics/healthcare repository, asks the writer to describe any physical, psychological, social, legal, economic or other risks to participants that the Principal Investigator (PI) foresees. Both immediate and long-range risks must be addressed. Where a risk is tied to a procedure proposed in the protocol, the writer also describes the alternative procedures that were considered and explains why they are not included.